**Five OAuth refresh values and where they belong (Managed Agents, Ruby SDK)**

You hold a token URL, a client ID, a scope string, a refresh token and a client secret for Slack. None of them is a top-level key of an `mcp_oauth` vault credential's `auth` in Claude Managed Agents (beta). The URL becomes `token_endpoint`, and the next three become `client_id`, `scope` and `refresh_token`. The secret goes one level deeper, in `token_endpoint_auth` with type `"client_secret_post"`. All of these are grouped in the hash named `refresh`.

```ruby
auth = {
  type: "mcp_oauth",
  mcp_server_url: "https://mcp.slack.com/mcp",
  access_token: "xoxp-...",
  expires_at: "2026-04-15T00:00:00Z",
  refresh: {
    token_endpoint: "https://slack.com/api/oauth.v2.access",
    client_id: "1234567890.0987654321",
    scope: "channels:read chat:write",
    refresh_token: "xoxe-1-...",
    token_endpoint_auth: {type: "client_secret_post", client_secret: "abc123..."}
  }
}
```